**Q: To attach a group to a RelativityOne workspace with Claude's Relativity plugin, I assume `relone_add_user_to_group` is the only group-adding tool available. True?**

Not true. The Relativity plugin for Claude has a separate set of three tools for the groups attached to RelativityOne workspaces. `relone_add_workspace_group` adds a group to a workspace, `relone_remove_workspace_group` removes one, and `relone_list_workspace_groups` lists a workspace's groups. The tool `relone_add_user_to_group` belongs to a different set that deals with users and group membership, together with `relone_remove_user_from_group`. All of these appear among the 24 tools on the Relativity listing in the Claude marketplace, each carrying the `relone_` prefix.